**How to set up seats and spending on a Claude Team or Enterprise plan**

These steps use the admin features that Anthropic described on August 20, 2025 for its Claude business plans.

1. **Choose a seat type for each person.** Admins can assign either a standard seat or a premium seat, guided by what the individual user requires and by that user's role in the organization. A premium seat gives access to both Claude and Claude Code, Anthropic's coding agent, so the user can work with Claude through the entire development lifecycle.

2. **Buy and allocate the seats.** Seat management is self-serve. From the admin panel, an admin can purchase new seats, manage seat allocation directly and provision users.

3. **Decide who needs extra usage.** Anthropic says a Claude seat includes enough usage for a typical workday. For the times when a team needs more, an admin can enable extra usage for individual users. Extra usage is charged at standard API rates.

4. **Cap each user's extra usage.** The admin controls the maximum amount that a user can spend on extra usage. Anthropic presents this as a way to give users flexibility while admins get predictable billing.

5. **Set the wider spending limits.** Granular spend controls work at two levels: the organization as a whole and the individual user. Limits at these levels are meant to keep spending within budget while leaving flexibility for essential projects.